To have the Claude Desktop Code tab preview run a standalone script with `node`, name the script in an entry of `.claude/launch.json`:

```json
{ "name": "my-app", "program": "server.js", "port": 3000 }
```

This runs `node server.js`. Extra arguments for the script go in `args`, a string array used only alongside `program`. To run a command such as `npm`, `yarn`, or `node` with arguments like `["run", "dev"]`, put the command string in `runtimeExecutable` and the argument array in `runtimeArgs`.